# How to Deploy the Valuation Reviewer Managed Agent

This how-to covers the Valuation Reviewer template in Anthropic's anthropics/financial-services repository on GitHub. The template lives in `managed-agent-cookbooks/valuation-reviewer`, which is the Managed Agent cookbook for `POST /v1/agents`. The agent has the same source as the `valuation-reviewer` Cowork plugin, so the directory deploys that same agent as a Claude Managed Agent.

**Step 1: Export two environment variables.** The deployment needs `ANTHROPIC_API_KEY` and `PORTFOLIO_MCP_URL`.

**Step 2: Run the deploy script with the template's slug.** Do this from the template's own directory, because the path to the script is relative:

```bash
export ANTHROPIC_API_KEY=sk-ant-...
export PORTFOLIO_MCP_URL=...
../../scripts/deploy-managed-agent.sh valuation-reviewer
```

The README for the repository's managed-agent cookbooks says that this script uploads skills, creates leaf workers, and calls `POST /v1/agents` with the resolved config.

**Step 3: Look up the steering events.** The template's README does not list them inline. It points to the `steering-examples.json` file that ships with the template.

**Step 4: Arrange sign-off outside the agent.** Valuation Reviewer stages reporting for limited partners (LPs), and its README carries a warning under the label "Not guaranteed": "LP reports require IR and CCO sign-off outside this agent." IR is investor relations and CCO is the chief compliance officer. A successful deployment does not supply either approval, since both take place outside the agent.